**My agent runs `pip install`. Doesn't that require full internet access?**

*It also talks to one external API, so I assumed `unrestricted` was my only choice in Claude Managed Agents.*

No. In a Managed Agents (beta) cloud environment, `limited` networking with an explicit host list handles this and is the way to reduce network risk. Use this `networking` value:

```json
{
  "type": "limited",
  "allowed_hosts": ["api.example.com"],
  "allow_package_managers": true
}
```

The sandbox can then reach `api.example.com` plus the package manager hosts, a list of public registries and code hosts maintained by Anthropic that includes `pypi.org`. Allowed hosts generally accept uploads as well as downloads, so keep your list short. Reserve `unrestricted` for agents that must reach sites you cannot list in advance.